An engineering manager is told that the nightly reviewer remembers yesterday's findings. She asks how anyone would notice if it silently started from scratch one night.

The Claude Cookbook recipe "Build a scheduled repository reviewer" checks a resumed Python Claude Agent SDK run against the first run and prints a `RESUME-LINK` line with three fields. `same_session` shows that both runs share one session, so the resume itself worked. `prior_review_id_echoed` shows that the follow-up named the first review's id. `recalled_findings` counts how many of the first run's finding ids came back. The last two come from the structured replies, read with the recipe's helpers `finding_ids` and `string_items`:

```python
prior_ids = finding_ids(first.payload)
recalled_ids = string_items(second.payload.get("previous_finding_ids"))
matched = sorted(set(recalled_ids) & set(prior_ids))
echoed = second.payload.get("previous_review_id") == FIRST_REVIEW_ID
```

When all three hold, the reviewer answered from the review it already did. When one fails, the code prints `RESUME-LINK-BROKEN` on its own line, which her team can search for.